The ICD-10-CM Coding Skill in the Claude for Healthcare plugin follows a rule called documented specificity: it codes exactly what the clinician documented. When a clinical note doesn't subtype a condition, the skill assigns an unspecified code, and when the note does give the subtype, it assigns a specific one. It never infers complications from labs or imaging alone.